A recipe app tags thousands of dishes by cuisine using bulk Claude jobs. Its retry script resubmits every failure unchanged, and the same handful of requests fail night after night.

Failures in the Message Batches API carry the result type `errored`, and the error type tells you whether resending as-is makes sense. An `invalid_request_error` means the request body must be fixed before it is sent again. Other errors, such as server errors, can be retried directly. In the Python SDK the value is at `result.result.error.error.type`:

```python
for result in client.messages.batches.results(batch_id):
    outcome = result.result
    if outcome.type == "errored":
        if outcome.error.error.type == "invalid_request_error":
            print(f"Validation error {result.custom_id}")  # fix first
        else:
            print(f"Server error {result.custom_id}")  # retry directly
```

The script should send the first group to a developer for correction and resubmit only the second group automatically.